**`networking` on an environment variable credential**

The `networking` object sets which outbound hosts receive the secret of an `environment_variable` credential in a Managed Agents vault (Claude API, beta). It has two forms. With `type: "unrestricted"`, the secret is substituted on any host that the session's Environment network policy permits egress to, and that policy is the only boundary on where the secret can reach. With `type: "limited"`, the secret is substituted only on requests to the hosts listed in `allowed_hosts`.